Imagine that the Secret created by the setup component has disappeared from a Claude Enterprise MCP tunnel stack that runs on Argo CD with your own CA. Setup has to run once more. The same is true for a new cluster, for a new CA (at the sync that replaces it), and for a new tunnel ID or domain (at the sync that corrects the wrong value). In any of these four cases, run a single full sync with `setup.skip: false`, then return the value to `true`.